**Q: Our naming convention uses underscores everywhere. Any reason not to do that for routes in a Claude Enterprise MCP tunnel?**

Yes: use hyphens. A wildcard certificate doesn't cover an underscore, so Anthropic rejects the proxy's certificate for a route named something like `team_wiki`, and the proxy logs `tls handshake failed` for each request.

To fix an existing route, rename it with hyphens, such as `team-wiki`, and apply the change. The route name is the subdomain of the connector URL, so renaming the route changes that URL. Finish by adding the connector in claude.ai with the new URL.